# How to publish a new plugin from an archive with the Python SDK

This procedure uses the Plugins API, which is available to Claude Enterprise organizations only (not Claude Console organizations, and not organizations with HIPAA readiness enabled). You need an Enterprise Admin API key with the `write:plugins` scope.

**1. Package the plugin.** Build one `.zip` or `.plugin` archive. The request has no fields for naming the plugin: `name`, `display_name`, `description`, and `manifest_version` are all taken from the files you upload.

**2. Choose the optional fields.** `POST /v1/organizations/plugins` takes a `multipart/form-data` body. Besides `files[]` (one archive, or one part per file), it accepts:

- `marketplace_id`: an organization-owned `manual` marketplace. Without it, the plugin goes to the organization's library marketplace, which is created on first use.
- `release_notes`: at most 5,000 characters. The notes appear in claude.ai's version history and are returned on the version.

**3. Upload.**

```python
client = anthropic.Anthropic()

with open("dist/sales-toolkit.zip", "rb") as archive:
    plugin = client.organization.plugins.create(
        files=[archive],
        release_notes="First release",
    )

print(f"id: {plugin.id}")
print(f"served_version_id: {plugin.served_version_id}")
```

This single call creates both the organization-owned plugin and its first version. No separate step is needed to select what members get, because the first version becomes the served version, identified by `served_version_id`.

**4. Expect a pending scan.** With content scanning on, the returned plugin shows `content_scan.status` as `processing`. The verdict comes asynchronously, so the create response cannot tell you whether the scan passed.

**5. Plan for failures before automating.** The SDK can resend a failed upload on its own, so one call in your code may amount to more than one upload attempt.